**Using fewer output tokens with Claude Sonnet 5.6**

Reducing token use on Claude Sonnet 5.6 can't be done by disabling thinking, since that model offers no way to turn it off. The reasoning that Sonnet 5.6 produces ahead of a reply counts toward the bill as output tokens. For developers who want that count to be smaller, Anthropic's recommendation from December 21, 2026 is to pick a lower effort level, which a request sets with `output_config.effort`.